**Getting a stalled run moving after an unpause**

An agent on a self-hosted Claude Managed Agents server can report `active` while a workflow run shows no progress. That is expected for a run that was paused along with the agent, since unpausing leaves it paused. Its time limit keeps being used up meanwhile. The way forward is a message to the session, asking the agent to resume that workflow run.